**Picking the default environment for cloud sessions in Claude Code**

*Question:* When I start cloud sessions from the CLI, how do I choose which cloud environment they use by default? I guessed `/remote-control`, but that seems to be something else.

*Answer:* You want `/remote-env`. This Claude Code command chooses the default cloud environment for the cloud sessions that you start from the CLI.

```
/remote-env
```

The similar names are easy to mix up. `/remote-control` (alias `/rc`) makes your current session available for Remote Control from claude.ai, and it requires a claude.ai subscription. Choosing the default environment for CLI-started cloud sessions is the job of `/remote-env`.